After a frustrating session, freelance developer Jonah gets a feedback survey in Claude Code that offers to share his transcript. Before saying yes, he wants to know whether his `CLAUDE.md` instructions would be included.

They can be. Claude Code 2.1.224, released August 7, 2026, changed the feedback-survey transcript share so that, with your consent, it also uploaded the model settings of the last request. Those settings are the system prompt, which contains your `CLAUDE.md` instructions, along with the tool definitions and the model parameters.

Secrets continued to be redacted as before. If the share turned out too large, these added fields were the first to be dropped. Jonah's choice is the consent step: agreeing on 2.1.224 or later sends the transcript plus those model settings, size permitting.